A **Selected** telemetry destination, one that receives Claude API spans only from chosen workspaces, can be joined or left by a workspace's own admin. The person needs the developer role in the organization plus the Workspace Admin role in that workspace. On the Console's OpenTelemetry settings page, they set the **Workspace** filter to the workspace and open **More actions** in the destination's row. Claude Platform on AWS is the exception: its Console lacks the Workspace Admin role, and the IAM policy decides instead.